Projects in Claude are workspaces for work whose context accumulates over time. A user can upload documents and build up conversation history, and everything stays organized in one place. Typical fits are a product launch with evolving plans, research that builds on previous findings, and a campaign that unfolds over weeks. Projects have a limit: they are bounded, so any context uploaded to a Project exists only in that Project and doesn't carry over to conversations elsewhere in Claude.